**Q: I administer our Anthropic organization and script things in PHP. Can the SDK set up telemetry destinations, change a workspace's rate limits, or force someone to log out?**

All three are covered, each from a different release of the Anthropic PHP SDK. Telemetry destinations joined the Admin API in version 0.58.0 (2026-10-14), along with a telemetry destination test endpoint. Workspace rate-limit updates joined the Admin API in 0.60.0 (2026-10-20). Support for signing organization members out everywhere came in 1.6.0 (2026-11-05).

A script that does all three jobs needs 1.6.0 or later. Moving there from a 0.x release passes through 1.0.0, which was marked as a breaking change.